Search results that a `code_execution` call has already consumed, and finished with in the same turn, can be left out of a beta Messages API response on Claude Platform. The nested pair of a `server_tool_use` block and its result block is then dropped altogether. This never affects direct calls or `code_execution` calls that paused before completing, whose results are returned whole because they can be sent back on the next turn. To drop the pair, set `response_inclusion` to `"excluded"` on the `web_search_20260318` tool. Its default of `"full"` keeps the complete content.

```json
{
  "type": "web_search_20260318",
  "name": "web_search",
  "response_inclusion": "excluded"
}
```